Reading through the code of a podcast show-notes generator, a developer sees the style guide at the top of the prompt and `cache_control` markers in place, and concludes that prompt caching is working. A month later, notes are slower to start, and nothing in the repository explains it.

On the Claude API, cache hits should be verified from usage data, not from code review. A cache hit, or read, is a call that skips reprocessing the cached opening of the prompt. Code that looks right is no proof of one, since a change to the model, the tools or a request setting, or an edit to content already sent, can restart the cache.

So the developer checks the cache reads reported in usage. Where those reads drop for no visible cause, as in this slowdown, cache diagnostics show what changed.